Marguerite's team decides yes or no on new integrations in a Friday meeting, and the verdicts end up in the team's own ticket system. She wants the Go service behind that system to pass each decision on as soon as the ticket closes.

The Anthropic Go SDK has a beta method for each outcome on `client.Beta.Organization.ConnectorRequests`. `Approve` sends POST /v1/organizations/connector_requests/{directory_connector_id}/approve, and `Deny` sends POST /v1/organizations/connector_requests/{directory_connector_id}/deny. Each takes a `context.Context`, the `directoryConnectorID` and its own params type. Both return `*anthropic.BetaConnectorRequest`, so one variable can hold either result.

```go
var req *anthropic.BetaConnectorRequest
var err error
if approved {
	var body anthropic.BetaOrganizationConnectorRequestApproveParams
	req, err = client.Beta.Organization.ConnectorRequests.Approve(ctx, directoryConnectorID, body)
} else {
	var params anthropic.BetaOrganizationConnectorRequestDenyParams
	req, err = client.Beta.Organization.ConnectorRequests.Deny(ctx, directoryConnectorID, params)
}
```